The first month's Google Cloud bill surprised the founder of a three-person startup. They had connected Claude Code to their project, never chosen a model, and assumed that they were paying Sonnet prices.

On Google Cloud's Agent Platform (formerly Vertex AI), Claude Code's default primary model is `claude-opus-5-6`. Opus models cost more per token than Sonnet models, so a deployment that doesn't pin a primary model is billed at the Opus rate. To make Sonnet 5 the primary model, the founder sets the `ANTHROPIC_MODEL` environment variable to its full model ID:

```bash
export ANTHROPIC_MODEL='claude-sonnet-5'
```

The PowerShell form is `$env:ANTHROPIC_MODEL = "claude-sonnet-5"`. Running `/status` in the next session shows the resolved model on the `Model` line.